`preLoadWasm()` and `i18n.load()` are Client View calls in the Zoom Meeting SDK for Web: the first handles preloading and the second loads the language. Component View, the embeddable alternative to the full-page Client View, needs no preloading, and it takes the language as an init option passed to `client.init()`.

```javascript
await client.init({
  zoomAppRoot: meetingSDKElement,
  language: 'en-US',
});
```